**I'm new to this plugin. Beyond listing the positions, what does the alts brief actually warn me about?**

Step 4 of the alts-brief skill, in Anthropic's Claude for Financial Advisors plugin, raises five flags on a household's alternative investments, and the skill calls them the point of the brief:

- cash needed for upcoming capital calls;
- alts % vs. target, which compares alternatives' share of household assets under management with the IPS target allocation;
- concentration in one manager, strategy or vintage year;
- unfunded concentration, meaning the fund with the largest share of remaining unfunded commitment;
- stale as-of data, meaning positions whose valuation date is old.

Their purpose is to surface what needs the advisor's attention, beyond the data in the tables.